Claude Haiku 5.5's image limits, 2,576 pixels on the long edge and 4,784 visual tokens, are the values that coordinate rescaling code must use. Images above either limit are downscaled under the high-resolution image tier. Code that converts point or bounding-box coordinates with other limits, such as the 1,568 pixels and 1,568 visual tokens of Claude Haiku 4.5, can get wrong positions, and the API returns no error to flag it.